To write job descriptions that show what a team really does and what its culture is like, give Claude the documents that describe the team. Useful ones are earlier job descriptions, the team's charters and the internal requests for headcount. Collecting them in a Claude project, a self-contained workspace where uploaded files inform every chat, turns that project into a job description generator for drafting new roles with Claude.